The invention-intake skill in Anthropic's ip-legal plugin (claude-for-legal repository) lists three green flags (✓) for software and AI inventions on its § 101 eligibility screen. The first is a technical improvement to the computer itself: a new architecture, training technique, hardware/software interface or security mechanism. The second is specific technical means, not just results. The third is an improvement to a technical field such as image processing, compression, cryptography or robotics, with the technical means described.